**Picking the authoritative refusal field in Managed Agents**

*I'm normalizing Managed Agents events into a warehouse table and want one source column for "refused". Is `stop_details` or `stop_reason` the trustworthy one?*

Neither works as a single column. The `session.status_idle` event marks the end of a refused turn, and each of its two refusal fields has a gap:

- `stop_reason.type` can be `"end_turn"` on a turn that was refused.
- `stop_details` can be `null` on a turn that was refused.

Store both values, then derive your flag: the turn counts as refused when `stop_details.type` or `stop_reason.type` equals `"refusal"`. Make the `stop_details` column nullable, since that field is also `null` on every turn that wasn't refused. This refusal behavior is always on in Managed Agents, and it's in beta on the Claude API and Claude Platform on AWS.